launch-your-agent is an educational skill for Claude Code, according to the README in Anthropic's anthropics/launch-your-agent repository. It walks the user through composing managed-agent primitives, the building blocks of Claude Managed Agents, to solve the user's own problem. The teaching has a cost: because the skill explains each step, it is more token-intensive than a purpose-built agent would be.